**Design note: data handling status of MCP tunnels on Claude Platform**

*Scope.* This note records the data handling status of MCP tunnels, the Claude Platform feature that links a workspace to private Model Context Protocol (MCP) servers. The endpoint that the status applies to is `/v1/tunnels`.

*Zero data retention (ZDR).* MCP tunnels are not eligible. The feature is a research preview, and its security model is where the data-flow boundary and the subprocessor details are laid out.

*HIPAA.* MCP tunnels are not eligible for HIPAA either.

*What the security model says about the transport.* Cloudflare provides the outbound transport and acts as a subprocessor for this research preview. It cannot read MCP request or response payloads. It does receive connection metadata:

- the egress IP address of the host running cloudflared, Cloudflare's open-source tunnel connector
- a cloudflared host fingerprint
- connection timing and byte-volume
- the `*.tunnel.anthropic.com` subdomain assigned to the tunnel

Anthropic's agreement with Cloudflare restricts how Cloudflare uses this telemetry. Unreadable payloads and eligibility are separate matters: the transport provider's inability to read MCP traffic does not make tunnels ZDR eligible or HIPAA eligible.

*Who consumes the tunnel.* On the Claude API, the Messages API and Claude Managed Agents can both call tunneled servers. Each supports all models and each is at research preview status, so a design cannot reach a more mature version of the feature by picking one API over the other.